`oncall-init` is the setup skill of the claude-tag-oncall plugin for @Claude Tag in Slack, and it saves the oncall memory: one file for the workspace, one section per team. Every skill in the plugin looks for that memory first and uses whatever is there, including channel naming patterns, rotation and services, which tools Claude can reach, runbooks and dashboards, and how the team runs incidents. The plugin works standalone too, though better after setup.